**Q: What are the parts of `inference_data_privacy` in the Anthropic Terraform provider, and how is it shaped?**

A: On `anthropic_beta_workspace`, the `inference_data_privacy` block has three optional members. `human_review` says whether Anthropic's human review applies to the Workspace. `safeguards_storage` says where the data that Anthropic's safeguards systems retain for it goes. `transcripts_storage` says where copies of its transcripts and cases (Anthropic's safety findings about those transcripts) go.

`safeguards_storage` takes one of the nested attributes `external`, `internal` or `none`, for example:

```terraform
betas = ["efs-2026-10-01"]
inference_data_privacy = {
  safeguards_storage = { internal = {} }
}
```

The `efs-2026-10-01` value in `betas` is needed. Without it, an apply that sets `inference_data_privacy` fails, and Terraform reads no value for it.